Splitting a telemetry setup so that the collector token lives in the organization's managed configuration while `OTEL_EXPORTER_OTLP_ENDPOINT` lives in a cloud environment's variables doesn't work for Claude Code cloud sessions. Claude Code drops endpoint variables defined outside managed settings as soon as a credential is set through the server-managed route. An OpenTelemetry collector that demands authentication therefore needs the full export, credential and endpoint together, defined in server-managed settings. Claude Tag sessions aren't covered by that route.